**Code review: a Python helper that picks Claude's computer use tool**

The pull request selects a computer use tool version from the platform name:

```python
def computer_tool(platform: str) -> str:
    if platform == "bedrock":
        return "computer_20251124"
    return "computer_toolset_20260801"
```

**Comment 1: the model is missing from the signature.** Amazon Bedrock does not accept `computer_20251124` for every model. Claude Opus 5.6 and Claude Sonnet 5.6 reject the earlier computer use tools on Bedrock as well as elsewhere, so the first branch hands them a version they refuse. They need `computer_toolset_20260801`.

**Comment 2: the Bedrock branch is valid for four models.** Claude Opus 5.5 and Claude Sonnet 5.5 still accept `computer_20251124` on Bedrock, even though the Claude API and Google Cloud take only the toolset for them. Claude Fable 5.2 and Claude Mythos 5.2 also allow `computer_20251124` on Bedrock and reject it on every other platform. Those two models take the toolset wherever computer use is offered, so they need no special branch.

**Comment 3: release status differs by version.** The toolset is GA and needs no beta header, whereas `computer_20251124` and older versions are beta on all five platforms (Claude API, Claude Platform on AWS, Bedrock, Vertex AI, Microsoft Foundry).

**Comment 4: do not add `computer_20250124` as a fallback.** Claude Sonnet 5.5, Claude Fable 5.2 and Claude Mythos 5.2 reject it on every platform.

Suggested revision, covering these six models and keyed on display names:

```python
def computer_tool(model: str, platform: str) -> str:
    if platform == "bedrock" and model in {"Claude Opus 5.5", "Claude Sonnet 5.5"}:
        return "computer_20251124"  # beta
    return "computer_toolset_20260801"  # GA, no beta header
```